The customer-inquiry-intake skill in the Claude for Manufacturing plugin scores each line of an RFQ and then rolls the results up. Every line gets its own `line_recommendation`. The recommendation for the whole inquiry is `bid`, `no_bid` or `partial`, and each entry in `would_change_recommendation` names the line it moves. A result like "No-bid line 1" must live in those fields and never only in prose, because the plugin's `quote-build` skill reads the fields to decide which lines to quote.